Two items in the Rootly plugin for Claude are tied to particular moments, as its page at claude.com/marketplace/plugins/rootly shows. One moment is the start of a session, and the item that runs then is named `SessionStart`. The other is the point before a tool call, and what runs there is `PreToolUse`.